**Q: New to this. When my Zoom bot gets kicked off mid-meeting, what credentials does it use to get back in? Anything I need to fill in myself?**

The example bot in the Zoom plugin's Meeting SDK Bot (Linux) guide reuses what it cached. Its `attemptRejoin()` function passes the meeting number, password, OBF token and bot name to `joinMeetingWithRetry`. The OBF token is what lets the bot join "on behalf of" a user.

```cpp
bool success = joinMeetingWithRetry(
    cachedMeetingNumber,
    cachedPassword,
    cachedOBFToken,
    cachedBotName
);
```

One piece is left to you. If `isOBFTokenExpired()` returns true, a fresh token should be fetched from the REST API first, but the sample only logs a message and marks that call as a TODO. When the rejoin fails, the bot calls `cleanup()` and `notifyFailure("Reconnection failed")`.